Repeating an incomplete platform read gains nothing when it stopped for one of two reasons: continuing would have required a write, which these reads never make, or all of its calls returned errors, which a second attempt would only meet again. The brief instead keeps whatever fields were filled and labels the rest "— pending [source]" with the platform's name and the stated reason. A mix of answered and failed calls is a different case and is returned as `OK`. The status reserved for the two stopping cases is `PARTIAL`, in the alts-brief skill of Anthropic's Claude for Financial Advisors plugin.